Tunnel removal belongs at the very end of a Claude Enterprise MCP tunnel's life. It is the cleanup action for a tunnel set up with Docker Compose, and it carries one condition: do it only when the tunnel isn't needed anymore. Finishing setup and passing the test tool call are not reasons to remove it, since the custom connectors in claude.ai use URLs built from the tunnel's domain.